Making sense of what a team said in a survey involves pulling in the responses, summarizing feedback, spotting themes and deciding what comes next. The Claude marketplace lists a plugin that handles these tasks: it retrieves responses and results, identifies themes and converts team responses into clear insights and next steps. Drafting help for questions, activities and engagement formats is part of the same listing. The plugin is named Polly.